A developer might tell Claude to "run artisan commands to clear cache and optimize the application" or to "set up API routes for a resource controller". Database work is requested the same way, with prompts such as "create an Eloquent model with relationships" and "generate a migration for a posts table with title and content columns". These four requests are the usage examples in the Claude marketplace listing for Laravel Boost, a plugin that is put to work by asking Claude for help with tasks specific to Laravel.